**What does `registration_pending` mean after a plugin upload?**

In the Claude Enterprise Plugins API, `registration_pending` is an `error_code` that arrives with status 503 and describes a partly finished upload. The files you sent were stored, but the plugin's skills could not yet be made available to members.

That makes it more specific than an ordinary 503, which usually signals a temporary failure that you retry with backoff if the request is safe to repeat. Uploads are not among the requests that are safe to repeat, since one can be stored even when the response is an error. Read `error.details.error_code` before your retry logic acts, and give `registration_pending` its own branch instead of treating it as an upload that never landed.